A podcast producer has a recorded conversation with a guest and wants follow-up questions for a second session. So far she has listened back with a notepad and written questions by hand. The Claude Cookbook notebook "Transcribe an audio file with Deepgram & use Anthropic to prepare interview questions!", published April 10, 2024, covers this job. Its earlier steps use Deepgram to transcribe an audio file from a URL and save the result as `transcript.json`. The final step reads the transcript out of that JSON file, sends it to Claude with `client.messages.create` in the Anthropic Python SDK, and prints what comes back. When that cell succeeds, she sees a list of interview questions based on her original audio. She needs a Deepgram API key for the transcription and a Claude API key for the questions.